A real-estate chat runs on several worker processes. A conversation that moved to a backup model on one worker goes back to the primary model when the next message lands on another.

The cause is that `BetaFallbackState` exists only in memory. In the Claude SDKs' client-side refusal fallback middleware (beta), this object holds the position of the fallback entry that took over after a refusal. To carry it between processes, save its index with the conversation and set that value on a fresh state. In Python:

```python
saved = state.index          # store with the conversation

state = BetaFallbackState()  # in another process
state.index = saved
```

The name varies by language. Python, TypeScript, PHP and Ruby use `index`, C# uses `Index`, Go has `Index()` and `SetIndex()`, and Java has `index()`.